**Q: Before I tick "This gateway checks that each token's subject belongs to your organization" in Claude Tag's Connect a gateway dialog, I assume I should leave `channel_principals` commented out in the gateway sample's config. Correct?**

Correct. That checkbox should be selected only if the gateway rejects every subject outside your organization. The Claude Tag gateway sample (anthropics/claude-tag-wif-gateway-sample) does this through two config mappings: `principals`, which holds exact agent subjects, and `organization_principals`, which matches your organization's subject prefix. The optional `channel_principals` mapping is keyed on the token's `slack_channel_id` claim and accepts a matching channel ID from any organization. Keep it commented out, which is how the example config ships it.